Spotting feature requests, opening Linear tasks, keeping CRMs (customer relationship management systems) updated, and sending product feedback to the teams that should receive it are all jobs handled automatically by one meeting intelligence platform built on Claude. Anthropic's customer case study lists these four tasks as the work of custom automations, a feature of the Circleback platform.